A climbing gym's route-description service copies its settings from a sister gym's deployment and immediately fails with a 404. The message quotes a long identifier that appears nowhere in the configuration, so the developer suspects a wrong URL.

A Claude API `not_found_error` reading "Workspace `<uuid>` not found." is about the `anthropic-workspace-id` header: it names a workspace outside the reach of the Developer API key on the request. The identifier looks foreign because the message uses the workspace's UUID and not the `wrkspc_` ID from the header.

Possible causes include a workspace that doesn't exist and a key that works only in a different workspace. With a key scoped to the organization, the key's owner may also lack access to the named workspace. The developer should compare the copied header value with the key's scope.